**Tool call as verification of a corrected MCP tunnel value**

A tool call through the tunnel is the test that verifies a corrected domain or ID on a Claude Enterprise MCP tunnel. It comes after deployment. The deployment steps exist in two sets, one for your own server certificate and one for a certificate that setup issues, and you complete only the set that matches your install. For a research preview tunnel, the procedure applies on release 3.0.0 or later.